**Our team keeps arguing about webhooks versus polling. Could Claude help us settle it, and do we even have to pick just one?**

Claude can help, and you don't have to pick only one. Anthropic's guide "How to integrate APIs seamlessly" (October 27, 2025) says that Claude can analyze your specific use case and API constraints and recommend the approach that fits your requirements, including hybrid strategies that combine both methods. The guide says the decision rests on latency requirements, data volume and infrastructure constraints, so those are the details worth describing. It lists "Compare webhook vs polling for real-time inventory updates" among the common integration questions to ask Claude.